**The Agent tool**

`Agent` is the Claude Code tool that spawns a subagent, a worker with its own separate context window. The subagent goes through its task autonomously and then returns a result to the parent conversation. That final result is all the parent receives, since the intermediate tool calls and their outputs stay hidden from it. Setting `maxTurns` in the subagent definition caps how many turns the subagent runs.